**Reviewing a teammate's changes with Claude Code**

Suppose a colleague has opened a pull request and you need to understand what it changes before you review it. You can get a guided explanation of the changes by giving Claude Code two things: the pull request's URL, pasted into the conversation, and a request such as "walk me through the diff." Git help in Claude Code therefore extends beyond committing your own fixes to going through work submitted by other people.